**Starting an agent container under gVisor with Docker**

Moving a Claude Code or Agent SDK agent container onto gVisor, so that its system calls are intercepted in userspace, takes three steps in Docker: install a runtime, configure the daemon, and pick the runtime at launch. The daemon configuration goes in `/etc/docker/daemon.json`, under the `runtimes` key, and gives the runtime's path:

```json
{"runtimes": {"runsc": {"path": "/usr/local/bin/runsc"}}}
```

The launch command then carries a `--runtime` flag:

```bash
docker run --runtime=runsc agent-image
```

The runtime to install, and the name used in both places, is `runsc`.